Month-end at Hana's manufacturing company is a scatter of chores. She posts journal entries, reconciles accounts, assembles statements and explains why actuals missed plan, while the auditors' request list waits in her inbox. As controller, she would like one assistant setup that covers that whole range.

The Finance plugin for Claude Cowork is built for it. It streamlines finance and accounting workflows from journal entries and reconciliation through financial statements and variance analysis. Its purpose is to speed up audit prep, month-end close and keeping the books clean.

Hana adds the plugin in Cowork and gets eight close-week skills, including `/financial-statements` and `/variance-analysis`. If an admin manages plugins at her company, the Finance plugin may not be available to her yet.